Your own plugin marketplace is the way to share a Claude Code mod with a team. It can be a private repository that holds one directory for each plugin, and you list the mod in it. Registering the marketplace in a repository's settings goes a step further: everyone who works in that repository gets the marketplace added.